**Why an older Google add-in session gets relabeled**

A Claude Enterprise user's session in the Claude add-in for Google Sheets, last active on or before October 5, 2026, may be labeled `office_agents` in Compliance API local session results. When the user resumes work there, the label becomes `office_agents/google_sheets`. Sessions in the Google Docs and Google Slides add-ins follow the same pattern, since recording of the Google-specific values began on that date. The newest activity in a session determines its label, which is why a stored copy of `product_surface` can go out of date.